Before approving a rewrite of an overnight processing job, a finance lead at an insurer asks the developers for evidence that sending work to Claude asynchronously really lowers the bill.

The feature in question is the Batch API on the Claude API, which processes a set of requests within 24 hours and bills every token at 50% off. The Claude Cookbook's cost optimization guide, published August 9, 2026, measured it on an Opus model. Ten claim-triage requests were sent once synchronously and once as a batch. The synchronous run cost $0.7379 and the batch cost $0.3653, which was 50% cheaper. Input token counts were identical in both runs; claim CLM-001, for instance, used 11,452 input tokens each time.

The team can repeat that comparison on its own requests, provided the job is neither user-facing nor bound to a deadline.